Tags can be assigned through the Zoom API either to a single Zoom Room or to Zoom Rooms selected by location ID, and both routes use one granular OAuth scope. Taking tags off a room uses a different one. The Zoom plugin's `granular-scopes.md` file names the scopes as follows:

```
Assign Tags to a Zoom Room                zoom_rooms:update:room_tag:admin
Assign Tags to Zoom Rooms By Location ID  zoom_rooms:update:room_tag:admin
Un-assign Tags from a Zoom Room           zoom_rooms:delete:room_tag:admin
```